**Cadence and Comparison in the report spec**

Cadence and Comparison are two fields of the report spec, the saved report definition used by the report-builder skill in Anthropic's Small Business plugin. Each has four options. Cadence is one-off, weekly, monthly or quarterly. Comparison is prior period, same period last year, target or none.

```
Cadence:      one-off | weekly | monthly | quarterly
Comparison:   <prior period | same period last year | target | none>
```